**If I hit a bug in the On-Call Kit, I can file a GitHub issue and Anthropic will get to it eventually, right?**

Don't count on that. The On-Call Kit, Anthropic's reference implementation for putting Claude in an incident channel, is provided AS IS. The README of anthropics/oncall-kit states that issues and pull requests are not monitored, so fixes for bugs and implementation of feature requests cannot be guaranteed. It also marks the project as not maintained and not accepting contributions. The README's stated model is that a team forks the kit and the fork becomes that team's code, so a fix or feature you need belongs in your own fork.